A team may want Claude to take a request from a Slack channel and file it as a ticket, or to post a status update in the tool where the work is tracked. An admin enables this by connecting Jira, Asana, or Linear and granting both read and write access. These services are examples of the issue tracking category of Claude Tag connectors.